Not every Idira Secure Workload Access issuer is reachable by Anthropic, and that affects how you register it for Workload Identity Federation with the Claude API. An unreachable issuer needs some other route for handing Anthropic the trust domain's public keys, chosen from the remaining JWKS source modes. The mode that it can't use, because a public issuer is required, is `discovery`.